The Activity Feed, the Compliance API's record of organization events, contains no entry when a user creates, edits, or deletes a scheduled task, whether in Cowork or as a Claude Code cloud scheduled task. Nor does any Compliance API endpoint return a list of those tasks for an organization. Deletion has a further effect: removing a task also removes the sessions that its runs started.